**`Anthropic(timeout=30.0, max_retries=3)` is the whole of my client config. Broken by 1.x or not?**

Not broken, as far as the HTTP change goes. The `anthropic` Python SDK 1.x runs its HTTP layer on `httpx2`, the maintained fork of `httpx`. The fork is API-compatible, so it has the same classes and the same behaviour. During a 0.x to 1.x upgrade, the swap matters only for `httpx` objects that cross the SDK boundary, meaning objects your code hands to the SDK or receives from it. A float and an integer are plain values, so this line needs no HTTP-related edit:

```python
from anthropic import Anthropic

client = Anthropic(timeout=30.0, max_retries=3)
```

An `httpx.Timeout(...)` object in place of `30.0` would be a different case, because it would have to come from `httpx2`.